A real-estate listing tool uploads some property descriptions with a time limit and others without. Its PHP code prints an end date after each upload by calling `format()` directly, and it crashes on the uploads that have no limit.

In the Anthropic PHP SDK, a file object from the Claude Files API carries its end time in `expiresAt`, and that property is `null` when the file has no expiry. The nullsafe operator handles both cases, where `$file` is the result of `$client->files->upload()`:

```php
echo $file->expiresAt?->format(DATE_ATOM), "\n";
```

The developer should also use `$client->files` with no beta header, which needs SDK 0.43.0 or later. Requests that still send the older `files-api-2025-04-14` header behave differently: they get the expiry field back only when an expiry was set on the file.